Claude Quickstarts, Anthropic's claude-quickstarts repository on GitHub, gives each project its own README and setup instructions. The steps are generally the same from one project to the next:

1. Clone the repository.
2. Navigate to the specific quickstart directory.
3. Install the required dependencies.
4. Set up your Claude API key as an environment variable.
5. Run the quickstart application.